When Protected Resource Metadata (PRM) discovery failed for a Model Context Protocol (MCP) server that required OAuth, Claude.ai formerly had another place to look. It took the server's own path, for example `/v1/mcp`, and added it to the end of `/.well-known/oauth-authorization-server`, giving `/.well-known/oauth-authorization-server/v1/mcp`. Anthropic's draft deprecation announcement in the anthropics/claude-ai-mcp GitHub repository calls this behavior the path-aware fallback and describes it as removed, with an effective date of January 8, 2026.